Two weather lookups for different cities change nothing and do not depend on each other, so running them at once is usually safe and cuts latency. Two writes to the same file are different: side effects, shared state and ordering requirements are signs that sequential execution might be the better fit. A developer makes this judgment whenever a Claude API response contains several tool calls, the situation called parallel tool use. Batched calls of the computer use or browser use tool are always run sequentially.